A community garden's PHP website has Claude draw a planting calendar each season. The volunteer developer's workaround is to ask Claude to print the file as text in its reply and then reassemble it by hand.

There is a direct route. Claude's code execution tool, which runs code in a sandbox, can create files in the Files API, and each one is fetched by its file ID. The REST endpoint is:

```text
GET /v1/files/{file_id}/content
```

In the PHP SDK the matching method is `$client->files->download()`, which suits the website itself. For a quick check from a terminal, the CLI command is `ant files download`.

The calendar persists in the Files API until someone deletes it, so the site can fetch it again late in the season. Data inside the sandbox container differs: it is retained for up to 30 days.